**Writing to a second reader**

A request that includes the Claude API's advisor tool (`advisor_20260301`, in beta) has two readers. The executor model carries out the task. The advisor, a higher-intelligence model that the executor consults mid-generation, receives your system prompt and your user messages as quoted context describing what the executor is working on.

That framing shapes how instructions land. A third-person remark, such as a sentence saying that the advisor ought to be concise, is followed much less reliably than a sentence spoken to the advisor itself. Of the placements Anthropic tested for shortening guidance, a line in the user message worked best:

```text
(Advisor: please keep your guidance under 80 words. I need a focused starting point, not a comprehensive plan.)
```

An agent framework can prefix the line a single time and leave it in place. The number is a soft constraint, and the advisor may run past it. Request about 80 percent of the length you can actually accept: a true ceiling of 150 words calls for a request of roughly 120.

The line affects more than length. In Anthropic's testing, the executor consulted the advisor more often once it was present. Total cost still fell, because the additional consults were each shorter. For the strongest tradeoff between cost and quality, combine the line with the timing guidance in Anthropic's suggested system prompt for coding tasks, or with the alternative block for Claude Haiku 4.5 executors if you swapped that in.

Consult frequency also responds to the effort setting. Lower effort can lead the executor to call the advisor less often. Measure several effort levels on your own models and workload, running each one both with the advisor and without it.